**Briefing: what a Windows machine needs for the Zoom Meeting SDK**

Anthropic's knowledge-work-plugins repository on GitHub includes a partner-built Zoom plugin, a Claude plugin for planning, building and debugging Zoom integrations. Its Meeting SDK skill contains a Windows reference file, `windows-reference.md`, which documents the Zoom Meeting SDK on Windows across dependencies, Visual Studio setup and troubleshooting.

The platform requirements in that reference are Windows 10 or later, or Windows Server 2016+. Both x86 (32-bit) and x64 (64-bit) architectures are supported. The IDE is Visual Studio 2019, 2022 or later, and the language standard is C++11 or later.

In the Visual Studio Installer, two workloads are required: "Desktop development with C++" and the Windows 10/11 SDK. C++ CMake tools appear in the same list but are optional, meant for CMake projects.

Third-party libraries come through vcpkg, a package manager for C++. The reference clones it into `C:\vcpkg`, bootstraps it and integrates it:

```powershell
git clone https://github.com/Microsoft/vcpkg.git C:\vcpkg
cd C:\vcpkg
.\bootstrap-vcpkg.bat
.\vcpkg integrate install
```

Two libraries are required, jsoncpp and curl. Each is installed for a triplet, the suffix such as `x64-windows` or `x86-windows` that follows the package name:

```powershell
# For x64
.\vcpkg install jsoncpp:x64-windows
.\vcpkg install curl:x64-windows

# For x86
.\vcpkg install jsoncpp:x86-windows
.\vcpkg install curl:x86-windows
```

Setting a default triplet is an optional last step, done with `$env:VCPKG_DEFAULT_TRIPLET = "x64-windows"`.